For a sales-reporting app, the assistant needs two abilities: working with spreadsheets, and following the company's own packaged report conventions. The developer wonders whether ready-made and in-house capabilities are attached in different places. In Claude Managed Agents (beta, header `managed-agents-2026-04-01`), both go in the `skills` array, a top-level field of the CreateAgent request body. The `type` key tells the two kinds apart.

```json
"skills": [
  { "type": "anthropic", "skill_id": "xlsx" },
  { "type": "custom", "skill_id": "skill_abc123", "version": "1" }
]
```

An Anthropic skill uses `"type": "anthropic"` with a `skill_id` such as `xlsx`. A custom skill uses `"type": "custom"` with its own ID, such as `skill_abc123`, and in this example the string `"1"` as its `version`. Skills are created through the Skills API with `POST /v1/skills`, which is out of beta. One agent can list up to 500 skills.